The token counting API, called with the model set to Claude Fable 5, measures a prompt under the tokenizer that Claude Fable 5 and Claude Mythos 5 launched with on June 9, 2026:

```
model: "claude-fable-5"
```

That tokenizer first appeared with Claude Opus 4.7. For identical text it yields roughly 30% more tokens than models that came before Claude Opus 4.7. The 30% figure is approximate, since the actual increase varies with the content and the shape of the workload.